**Could someone walk me through getting from a Claude `message` object to a plain category string? I'm following the ticket routing example and the parsing part lost me.**

It takes two steps in Python. First, find the text: the code goes through `message.content`, takes the first block whose `type` is `"text"`, and uses `""` if there is none. Second, search that text for the XML tags the prompt asked Claude to use.

```python
import re

summary_and_intent = next(
    (block.text for block in message.content if block.type == "text"), ""
)
summary_match = re.search(
    r"<summary>(.*?)</summary>", summary_and_intent, re.DOTALL
)
intent_match = re.search(r"<intent>(.*?)</intent>", summary_and_intent, re.DOTALL)
```

The category string is `intent_match.group(1).strip()` when a match exists. Check for `message.stop_reason == "refusal"` before parsing, because a declined response has no complete text.